**Shouldn't every TRES ledger link carry page=1 and pageSize=20 so it opens consistently?**

No. The `tres-ledger-link` skill in the TRES Finance plugin for Claude Code says to drop exactly those two values. TRES Finance ledger URLs do support pagination through two integer parameters, `page` and `pageSize`. The skill omits `page` when its value is `1`, and it omits `pageSize` when its value is `20`, which is the default. This fits its wider rule that the dashboard fills in defaults for whatever the user did not ask for, and that extra parameters only add noise to the link.